**Q: Repo settings enable a Claude Code plugin that I don't have. What's the command, and is once enough?**

From a shell in the project, run this with the plugin's key from `enabledPlugins` in `.claude/settings.json`:

```shell
claude plugin install <name>@<marketplace> --scope project
```

Then load it with `/reload-plugins` in your open session, or start a new session.

Once is enough only for that clone. With `--scope project`, you repeat the install in each clone you keep. To cover all your projects, use `--scope user` instead:

```shell
claude plugin install <name>@<marketplace> --scope user
```

If the plugin's marketplace isn't on your machine yet, add it before you install.